**Stated benefits of the Grasshopper Bank connector**

The Grasshopper Bank connector links Claude to the banking data of Grasshopper Bank customers, and its Claude marketplace listing claims three benefits for it. According to the listing, the connector accelerates routine analysis, supports financial decisions and gives deeper visibility into banking operations. The listing's own wording is: "Accelerate routine analysis, support financial decisions, and unlock deeper visibility into your banking operations."